`MCPClient` is the custom Python class in the Claude Academy course "Introduction to Model Context Protocol" that wraps the connection to a Model Context Protocol (MCP) server. It is used as an async context manager, entered with `async with`, and accepts a `command` and `args` for the server. In this example the command is `uv`, the arguments are `run` and `mcp_server.py`, and the client prints the server's tools.

```python
async with MCPClient(
    command="uv", args=["run", "mcp_server.py"]
) as client:
    result = await client.list_tools()
    print(result)
```